According to the Claude marketplace listing for managing Zscaler's cloud security platform, the user's own computer is where the included server component runs. That component is the Zscaler MCP Server. It is packaged with a set of skills (for example `zdx-audit-software-inventory`) and a set of slash commands (for example `/app-health`), and together they make up the Zscaler plugin for Claude.